Five points of the 32% saving that Anthropic reported for Claude Haiku 5.5 subagents disappear under fuller accounting. The figure compares a Claude Opus 5.5 orchestrator carrying a delegation prompt with Claude Opus 5.5 alone at `medium` effort, on 134 coding tasks in Claude Managed Agents in October 2026. It becomes 27%, with an interval of 25% to 30%, once one omitted item is priced in. That item is the evaluation's extra safety check on calls to the two custom tools, a sandboxed shell and file editor, which all agents used in place of the platform's built-in tools.